Every Sunday night, a grocery chain's app generates copy for its weekly deals with Claude, and the offers go live at 6 a.m. Monday. The developer uses the Message Batches API for asynchronous bulk processing and has hard-coded a one-hour wait before collecting the output.

A fixed hour is not a safe assumption. Most batches finish in less than 1 hour, but processing might take up to 24 hours. The actual time depends on the size of the batch, current demand, and the developer's request volume. A batch can also expire without completing inside those 24 hours.

A sturdier job submits at least a day ahead, on Saturday, and polls the batch's status rather than sleeping for a set time. After processing ends, it checks each request's `result` field, and any request marked `expired` goes into a new batch.